**Q: I'm new to this. After I find tile I like through the Flume plugin in Claude, can I keep it somewhere, and is there a way to contact someone at Flume about pricing?**

Yes to both. The Flume plugin for Claude, which finds and prices ceramic and porcelain tile and vinyl flooring for US projects, lets you save products and instant quotes to Flume projects. It also lets you send pricing requests and messages to Flume's sales team. You might, for example, save two porcelain tiles and their instant quotes to a Flume project, then send the sales team a pricing request or a message about them.